An event planner sorts her email by conference and wants a script that adds a category when a new event is booked, changes it later, and removes it afterward.

In the Zoom Mail API these are the Labels operations. The Mail reference of the partner-built Zoom plugin for Claude (`references/mail.md`, `rest-api` skill, repository `anthropics/knowledge-work-plugins`) lists six:

```
GET    /emails/mailboxes/{email}/labels            list_labels_in_mailbox
POST   /emails/mailboxes/{email}/labels            create_label_in_mailbox
GET    /emails/mailboxes/{email}/labels/{labelId}  get_label_in_mailbox
DELETE /emails/mailboxes/{email}/labels/{labelId}  delete_label_from_mailbox
PATCH  /emails/mailboxes/{email}/labels/{labelId}  patch_label_in_mailbox
PUT    /emails/mailboxes/{email}/labels/{labelId}  update_label_in_mailbox
```

Listing and creating use the collection path `/labels`. Everything that concerns one label uses `/labels/{labelId}`. Two methods change an existing label: PATCH, summarized as "Patch the specified label in mailbox," and PUT, summarized as "Update the specified label in mailbox." Her script creates with POST and cleans up with DELETE.